**Thread archive requests for a workflow run's threads**

A thread archive request aimed at one of a workflow run's threads returns 400 in Claude Managed Agents (beta) for as long as the run is open, whether it is running or idle. The error has `error.details.error_code: "workflow_run_open"`. One exception applies: a thread that the server has already archived. These threads are the session threads the server creates for the agents of a multi-agent program, and the server archives them too, so the client has nothing to do in response.